**`low` and `medium` effort on Claude Opus 5**

`low` and `medium` are effort levels below the `high` default on Claude Opus 5. Both produce strong quality while using a fraction of the tokens and latency of higher settings. They are meant to be used liberally, as the primary control for token cost and response time. One condition applies: use them wherever quality holds, which your own evals should confirm for each workload.